Picture a tutoring chat that runs for many turns, with the client uploading the full history to the Claude API each time. That repeated upload is where the wait sits, and the lever for it is message threads, added to prompt caching and not used in its place. Skip them if the application rewrites earlier turns, depends on context editing or compaction, or finishes each task in a single call.